**Option A, "Comply quickly," in the ip-legal cease-desist skill**

"Comply quickly" is option A among the responses to an incoming cease-and-desist letter in the cease-desist skill of Anthropic's ip-legal plugin. The skill says it fits when the claim is colorable (one a reasonable practitioner would make on the facts), compliance is cheap and the fight isn't worth it. The tradeoff is that it establishes a concession the sender may point to later and may embolden future assertions. The next step is to confirm compliance narrowly in writing without conceding the broader theory.